Gemini MCP is a Claude plugin that, according to its listing in the claude.com marketplace, lets a user ask a question in natural language and receive a grounded answer. The listing says those answers are drawn straight from the APIs of the Gemini digital-asset exchange, "with no copy-pasting, custom scripts, or manual data wrangling."